**Unapproved calls and paused calls in the same Bedrock agent**

One agent can execute a tool without asking and later pause on a different call until your client responds. Both outcomes are possible in the Claude Managed Agents beta on Amazon Bedrock. A program carried over from the Claude API may never have needed logic for paused calls, because the built-in tools there, called the agent toolset, don't wait by default. Add that logic when you port the program. The difference comes from the permission policy defaults, which are not the same on Amazon Bedrock as on the Claude API.